Job postings, seller profiles, video and podcast metadata, product listings, ad creatives, comments and reviews, and marketing copy under legal or brand review have one thing in common: each can be checked against a written policy. That shared trait is the condition Anthropic's content moderation cookbook gives for where its approach fits. The approach compiles the policy into rules, extracts fields from the content and lets an engine decide, and it is laid out in "Content policy enforcement with Claude".